**I'm new to this. What does Claude Science actually do, and could I back up a result from it if a colleague challenged me?**

Claude Science is Anthropic's application for the digital steps of research. Those steps include literature review, experiment design, data analysis, figure generation and writeups. On your second question, the application tracks the provenance of every artifact, meaning the record of where each output came from. Anthropic's Claude Science product guide gives the purpose of this tracking as letting results be reproduced and defended, which is the situation you describe when a colleague questions a figure or an analysis.